# Briefing for administrators: Claude Code 2.1.160 to 2.1.163

Claude Code is Anthropic's agentic coding tool, which runs in the terminal. Several changes in versions 2.1.160 through 2.1.163 concern people who deploy it across an organization.

**Version control.** Release 2.1.163 introduced two managed settings, `requiredMinimumVersion` and `requiredMaximumVersion`. Together they define an allowed range of versions. When the installed version falls outside that range, Claude Code refuses to start and directs the user to an approved version.

**Endpoint security.** Endpoint-security software can scan a newly installed binary. As of 2.1.162, both the background service startup and the verification step of `claude update` wait out that scanning. Earlier versions failed after 5 seconds.

**Usage metrics.** Since 2.1.161, the values in the `OTEL_RESOURCE_ATTRIBUTES` environment variable are attached as labels to metric datapoints. An administrator can therefore slice usage metrics by custom dimensions such as team or repo.

**Config files that can run code.** In 2.1.160, `acceptEdits` mode began prompting before it writes build-tool config files that grant code execution. The examples named in the changelog are `.npmrc`, `.yarnrc*`, `bunfig.toml`, `.bazelrc`, `.pre-commit-config.yaml` and `.devcontainer/`, and that list is not exhaustive.

**A retired variable.** Version 2.1.160 removed `CLAUDE_CODE_OPUS_4_6_FAST_MODE_OVERRIDE`. The environment variable is now a no-op, so setting it has no effect.

**Process cleanup.** The same release changed how background sessions are torn down. Whether teardown comes from `claude rm`, from `claude stop` or from the reaping of an idle session, running shell subprocesses receive SIGTERM before SIGKILL, which lets their cleanup handlers run.